An HR analyst at a furniture manufacturer has been asked to write a short note on what employees could do with their UKG records from inside Claude. He needs an exact list of capabilities, with the names that the components carry.

The UKG Anywhere plugin for Claude includes four skills, each with a display name and an identifier. UKG Directory is `ukg-directory-skill`, and it covers the employee directory, employment details, work location and org charts. Time Off & Accruals is `time-off-skill`, covering balances, time-off requests and accrual history. Employee Pay Statement is `employee-pay-statement-skill`, for pay statements, earnings, deductions and taxes. Search Documents is `search-documents-skill`, which gives answers from the company's policies and published documents. His note can therefore be organized under four headings: people, leave, pay and policy.